On a home automation hub, Claude is meant to adjust only the files in the `scenes/` folder. A code review shows that the file helper opens whatever path it receives, so a value like `scenes/../boot.cfg` would land outside that folder.

The hub uses Anthropic's text editor tool (`text_editor_20250728` for Claude 4 and later models), a client-side tool that runs in the developer's own environment. It has access to the local filesystem, so proper security measures are the implementer's job.

Two checks address this gap. First, validate the `path` of every tool call to prevent directory traversal, meaning a path that climbs out of the intended directory. Second, implement permissions checks before reading, creating or modifying a file. When a permission problem stops an operation, the application returns an error message in the `tool_result`, such as "Error: Permission denied. Cannot write to file."